**Worked example: a three-turn ledger on Claude Haiku 4.5**

This example follows an order lookup through the Claude API using Claude Haiku 4.5, a model that strips previous thinking blocks. Thinking and one tool are in use, and interleaved thinking is not enabled.

| Turn | Input | Output |
|---|---|---|
| 1 | Tools, user message | Thinking, text, tool use |
| 2 | Tools, user message, thinking, text, tool use, tool result | Text |
| 3 | Tools, user message, text, tool use, tool result, text, new user message | New thinking, then text if room remains |

Turn 2 returns only text. Interleaved thinking would let Claude reason after the tool result. It comes automatically with adaptive thinking, while under manual extended thinking its availability varies by model.

At turn 3 the user asks a follow-up. The thinking from turn 1 no longer counts toward the context window. Everything else carried forward still does, as does the new thinking being generated in this `assistant` turn. Should the window fill during that thinking, the output can be truncated there and the user gets no text response.

Claude Haiku 4.5 also has context awareness, shared only with Claude Sonnet 4.5, meaning it tracks how much window remains and manages long tasks against that figure. After each tool call the API supplies an update of this form:

```xml
<system_warning>Token usage: 35000/200000; 165000 remaining</system_warning>
```

The application does not write this tag or enable anything to receive the behavior, because the API injects it.